Which thread of a multiagent session has the largest context, and when was it active? In Claude Managed Agents (beta), a Developer or Admin can answer both in the Claude Console session viewer. Status, context size, and cost for every thread are listed in the Inspector panel's Threads tab, where selecting one shows its agent, model, context usage, and cost. Activity over time appears on the zoomable timeline minimap, which gives each thread a selectable lane.